**Q: Running the claude-quickstarts `openshell/` demo on a CI runner. The gateway log shows `Using compute driver driver=kubernetes`, then `sandboxes.agents.x-k8s.io is forbidden`. I never asked for Kubernetes. Why?**

The runner is itself a Kubernetes pod, as CI runners and cloud dev environments can be. With no compute driver set, the NVIDIA OpenShell gateway tries Kubernetes, then Podman, then Docker, and it takes `KUBERNETES_SERVICE_HOST` in its environment to mean Kubernetes.

The demo's runbook fixes this by pinning the driver to Docker in `~/.config/openshell/gateway.toml`:

```toml
[openshell.gateway]
compute_driver = "docker"
```

Setting `OPENSHELL_COMPUTE_DRIVER=docker` in the gateway's environment is the alternative. Either way, restart the gateway afterward, at a time when no session is live, since a restart stops every running sandbox.